A hiking companion app offers two features: short trail-note titles and long multi-day itineraries. The developer wants Apple's on-device model for the first and Claude for the second, and he is hunting for a global switch that does the routing.

In Claude for Foundation Models, the beta Swift package that adds Claude to Apple's Foundation Models framework on the OS 27 betas, the decision belongs to the app. Each `LanguageModelSession` receives whichever model the app passes to it. The note-title session gets Apple's on-device model, and the itinerary session gets a `ClaudeLanguageModel`:

```swift
let claude = ClaudeLanguageModel(
  name: .sonnet5,
  auth: .apiKey(ProcessInfo.processInfo.environment["ANTHROPIC_API_KEY"] ?? "")
)
let itinerarySession = LanguageModelSession(model: claude)
```

His own code picks the `model:` argument for each session. The key-based authentication above suits development.